**`downloads.claude.ai/claude-code-releases`**

`https://downloads.claude.ai/claude-code-releases` is the release address that Claude Code and its installer adopted in version 2.1.116 (April 20, 2026). It replaced an earlier location on `storage.googleapis.com`:

```
https://storage.googleapis.com/claude-code-dist-86c565f3-f756-42ad-8dfa-d59b1c096819/claude-code-releases
```

The switch applied to both parts, the Claude Code program itself and the installer, and the final path segment `claude-code-releases` stayed the same.